A JWT file that is replaced ahead of its expiry is how a Kubernetes pod holds its identity for Claude API Workload Identity Federation (WIF). With a lifetime of 600 seconds, a new token lands at the mount path before those seconds run out. The audience and lifetime have to be the ones the federation rule expects, for example `https://api.anthropic.com` as audience. Kubernetes provides this through a `serviceAccountToken` source in a `projected` volume:

```yaml
- serviceAccountToken:
    audience: https://api.anthropic.com
    expirationSeconds: 600
    path: token
```